The plugin-structure skill in Anthropic's plugin-dev plugin covers what to do when auto-discovery, the mechanism by which Claude Code finds and loads plugin components automatically, is not working. It says to confirm that component directories are at the plugin root and not inside `.claude-plugin/`, and to check that file names follow the conventions of kebab-case and correct extensions. It also says to verify that custom paths in the manifest are correct and to restart Claude Code to reload the plugin configuration.